A generic retry loop cannot recover a Claude Messages API call that was refused because a thinking block is bound to a different conversation. Each identical resend fails just as the first attempt did, and there is no partial output to keep, because the 400 is issued before the model generates anything. The request has to change, by removing the block or by using `"drop_block"`. This is how preserved thinking behaves on models such as Claude Mythos 5.2 when `prefix_mismatch_behavior` is `"error"` (beta header `thinking-binding-controls-2026-08-01`).